SuperLawyer, Law&Company's AI legal assistant for South Korean lawyers, became faster after a set of improvements that included the adoption of Claude 3.5 Sonnet. According to Anthropic's case study, those improvements reduced response times by over 40% while maintaining high accuracy. The case study adds that the upgrade allowed Law&Company to better serve its rapidly growing user base.